**Telling a whole agent team the same thing**

Getting one finding to three other members of a Claude Code agent team takes three messages, because each message names a single recipient. Once sent, every one of them is delivered automatically to the teammate it names. These two behaviors are called teammate messaging and automatic message delivery. They belong to agent teams, the experimental, disabled-by-default feature in which multiple Claude Code instances work under a lead and talk directly to each other.